**Our logs show Claude OAuth flows that start and never hit the callback, not even with an error. Is there a failure we don't get told about?**

Yes, there's one to plan for. In Claude Platform OAuth (beta), your back end sends a pushed authorization request (PAR) and receives a `request_uri`, which is single use and lasts 10 minutes. If the browser arrives with a `request_uri` that has expired or was already used, `auth.claude.com` displays an error page and doesn't redirect. Your redirect URI receives nothing, so no `error` parameter ever reaches your logs.

The old value can't be reused. To recover, send a new request to `https://auth.claude.com/v1/oauth/par` and begin the flow again with the new `request_uri`.